Placement in a Below, At or Above group is not meant to be permanent, so a differentiated English language arts plan must say outright that groups can be revised once the formative check is done. It must also show who is in which tier now and why: an earlier writing sample, an oral reading fluency (ORF) score or an exit ticket can be the basis, and when no diagnostic data exists the plan notes that the default profile was used. The `k12-lesson-differentiation` skill gathers all of this under Flexible Grouping.